**I'd rather not write my own pipeline from scratch. I heard the Bio-Research plugin's scvi-tools skill includes ready-made command-line scripts that I can string together. True?**

That's correct. The skill, in Anthropic's knowledge-work-plugins repository, has seven modular pipeline scripts in its `scripts/` folder, and it says to chain them together or modify them as needed. `validate_adata.py` checks data compatibility. `prepare_data.py` handles quality control (QC), filtering and selection of highly variable genes (HVGs). `train_model.py` trains any scvi-tools model. `cluster_embed.py` computes neighbors, UMAP and Leiden clustering, while `differential_expression.py` runs differential expression (DE) analysis. The last two serve particular workflows: `transfer_labels.py` does label transfer with scANVI, and `integrate_datasets.py` integrates multiple datasets. A basic training call looks like this:

```bash
python scripts/train_model.py prepared.h5ad results/ --model scvi
```